**Our notes say Claude's structured outputs are production-ready only on Anthropic's own API. Should I update them?**

Yes. Structured outputs, which make Claude's responses follow a schema that you specify, have stable status on the Claude API and on six other platforms:

- Amazon Bedrock
- Amazon Bedrock (bedrock-runtime)
- Claude Platform on AWS
- Claude Models on Google Cloud (Anthropic managed)
- Claude Models on Google Cloud (Google managed)
- Microsoft Foundry

The Anthropic-managed and Google-managed offerings on Google Cloud are separate entries, and both are stable. The same holds for the two Bedrock entries. You also need a model that supports the feature, such as `claude-opus-5-6` or `claude-sonnet-5-6`.